**Flai Google: a briefing**

Flai Google is a plugin in the Claude marketplace for analyzing data from two Google products, Google Analytics and Google Ads. Its maker is FlaiData, and its marketplace listing describes it in one line: "Free, open-source Google Analytics and Google Ads analysis." The plugin is filed under two categories, Marketing and APIs, and the listing carries an "Add to Claude" button.

*Developer tier.* The marketplace shows a developer tier for Flai Google, and that tier is Verified. A Verified plugin comes from a developer whose identity Anthropic has verified. In this case the developer is FlaiData, so the label means that Anthropic has verified FlaiData's identity.

*Components.* Two of the items included with the plugin are named Ads and Analytics. Each carries the same label, "Runs on your computer", so both components run on the machine of the person who uses the plugin.

*Summary of the listing details:*

- Plugin name: Flai Google
- Made by: FlaiData
- Cost and code: free and open source
- Subject of analysis: Google Analytics and Google Ads
- Categories: Marketing, APIs
- Developer tier: Verified
- Components that run on the user's computer: Ads, Analytics